Dispatchers at a bike-share operator say the overnight rebalancing plans read differently since the developer let Claude Opus 4.6 decide for itself when to reason. They want the previous setup back while the developer investigates.

The change is reversible on this model. The developer had switched to adaptive thinking, where `thinking.type` is `"adaptive"` and `output_config.effort` sets the depth. Claude Opus 4.6 and Claude Sonnet 4.6 still accept extended thinking, the older mode with a fixed token budget, although it is deprecated on both.

To undo the move through the Claude API, set `thinking.type` back to `"enabled"` and restore the `budget_tokens` value. Make that change between turns of the conversation. Expect the next request to miss the prompt cache, since the thinking settings belong to the cached prompt. Claude 4.7 and later models offer no such undo, because they reject `"enabled"`.